To carry out QuickBooks Online and Xero bookkeeping inside Claude, one marketplace plugin relies on MCP (Model Context Protocol) servers together with a skill. Its listing in the Claude plugin marketplace names them as the NumbersGame MCP servers and the NumbersGame Wizard skill. Both carry the name of the plugin that works through them, NumbersGame.